**Q: Setting up an eval for Claude's advisor tool. Is effort worth including as a variable, or can I fix it at one level?**

Include it. With the advisor tool (beta on the Messages API, type `advisor_20260301`), the executor is the model doing the task and the advisor is the stronger model it consults. Lowering the effort setting can make the executor call the advisor less often, so a result measured at one effort level may reflect a different consult rate than another level would produce.

Compare several effort levels using your own models and your own workload, and run each level twice: once with the advisor tool in `tools` and once without it. Recording the number of advisor calls in each run shows whether lower effort reduced consults in your case.